**Worked Example: Reading a Support Scorecard After a Claude Routing Rollout**

Suppose a support team routes tickets with Claude and records these hypothetical results after one month. All four metrics apply to any routing system, with or without an LLM.

| Metric | Team's result |
|---|---|
| Average time-to-assignment | 2 minutes |
| First-contact resolution rate | 72 percent |
| Average handling time, non-critical issues | 30 hours |
| Customer satisfaction (CSAT) | 88 percent |

Time-to-assignment is the delay between a ticket's submission and its assignment. Two minutes is inside the under-5-minute average that best-in-class systems often achieve. Many systems aim for near-instantaneous routing, which LLM implementations make possible. Quicker assignment generally brings quicker resolutions and happier customers.

First-contact resolution rate is the percentage of tickets settled during the first interaction with the customer. At 72 percent, the team sits within the typical industry range of 70 to 75 percent, short of the 80 percent or more that top performers reach.

Average handling time covers a ticket's resolution from start to finish. Benchmarks differ widely by industry and complexity, but many organizations try to keep non-critical issues under 24 hours. If the team adopted that goal, 30 hours misses it by six.

CSAT reflects overall happiness with the support process and often comes from surveys sent after an interaction. The target is 90 percent or higher, and top performers often score at least 95 percent. The team's 88 percent is two points below target, which leaves handling time and CSAT as the two numbers to improve.